In Claude Managed Agents (beta), `next_page` carries the cursor that fetches the following batch of a list. It appears in the response of endpoints that paginate with the `page` / `next_page` scheme, which most Managed Agents list endpoints do. While results remain, its value goes into the `page` query parameter of the next request. Once the list is exhausted, the field is `null`. The fragment below shows the relevant field of a final page.

```json
{ "next_page": null }
```